**Troubleshooting Claude Tag: whose access and whose usage?**

Claude Tag is the Slack surface for Claude, in beta on the Team and Enterprise plans. Teams delegate tasks by tagging @Claude in a channel, and Claude draws context from the channels it has joined. Most confusion about access and usage clears up once you know where in Slack the conversation took place.

**Symptom: two colleagues with different access tag @Claude in the same channel and get the same capability.**
This is expected. In a channel, Claude Tag acts under its own identity, not as the person who tagged it, and uses the access attached to that channel's scope. As the beta stands, that access is the same no matter who is talking to Claude.

**Symptom: Claude can do different things in a direct message than in a channel.**
Direct messages and the assistant panel follow another rule. There, Claude carries the member's own account capabilities instead of a channel's access.

**Symptom: a member's seat usage rose after working with Claude in Slack.**
Check whether the work happened in direct messages or the assistant panel. That usage counts against the member's own seat and its limits, not against the Claude Tag balance.

**Symptom: channel usage keeps growing even though member caps are set.**
Member caps do not cover it, because channel usage is billed to the organization rather than to individual seats. Claude Tag has limits of its own, set organization-wide and per channel.

**Symptom: an admin received a usage alert for Claude Tag.**
Claude Tag's limits come with admin alerts at two thresholds, 75% and 95%.